Bukola Vu tests a shipping tool on her MCP server and worries that a postal code typed on the command line will arrive as a number. She has been wrapping values in extra quotes just in case.

With `mcpdo`, the experimental client in `@modelcontextprotocol/inspector`, that workaround is unnecessary. In `tools/call`, values given as `key:=value` or `--tool-arg` take their type from the tool's input schema. If `zip` is declared `"type": "string"`, the text goes through as typed:

```bash
mcpdo @my-server tools/call quote_shipping zip:=10001   # sends "10001"
```

Properties declared `number`, `integer`, `boolean`, `object` or `array` are parsed as JSON instead. If Bukola types something that can't be parsed into the declared type, such as a word for an `integer` property, `mcpdo` reports a usage error that names the offending key. Inline JSON objects and `--tool-args-json` skip this typing and go verbatim.